**`cacheScope: "public"`**

`"public"` is one of the two values of `cacheScope`, the field in a Model Context Protocol (MCP) `DiscoverResult` that sets the scope of caching for a `server/discover` answer under version 2026-07-28. It means the response does not contain user-specific data. Any client or intermediary, such as a shared gateway or a caching proxy, MAY therefore cache the response and serve it across authorization contexts.

```json
"cacheScope": "public"
```